**Early averages can differ from the final retrieval score**

After only 10 questions, average Mean Reciprocal Rank (MRR) stood at 0.8500; ten questions later it was 0.6667; the full set of 100 gave 0.7733. Recall followed a similar path, going from 0.8000 to 0.6750 and ending at 0.7142, while precision moved from 0.5000 to 0.4000 to 0.4533. These readings came from the recorded Level 2 (Summary Indexing) run in Anthropic's Claude Cookbook guide on retrieval augmented generation, dated July 2, 2024. They are visible because the guide's Python function `evaluate_retrieval` reports its current averages each time another 10 items are processed.